With Claude's help, a neuroscience graduate student finished a planned analysis weeks ahead of schedule, and his only thought was to move the next deadline forward. Lesson 32 of the Claude Academy course AI Fluency for Scientists (beta) offers another use for that speed. Titled "Think more ambitiously: level up your ideas," it takes 2 minutes and teaches that AI can make an idea more ambitious as well as carry it out faster. Doing the same project sooner is only one of his options. In the lesson's exercise, he asks Claude to take one of his experiments and show three ways to think more ambitiously about it, and then gives Claude feedback on its ideas as he would to a colleague.